**`"subject_prefix": "system:serviceaccount:*"` and what it admits**

This setting belongs to the `match` block of a Workload Identity Federation (WIF) rule, the object that decides which Kubernetes tokens can be exchanged for Claude API access tokens.

```json
"match": { "subject_prefix": "system:serviceaccount:*" }
```

Each projected service account token has a `sub` claim of the form `system:serviceaccount:<namespace>:<service-account>`, so this prefix matches every service account in the cluster. The result is dangerous: any pod can obtain a federated Anthropic token. The block shown also lacks `audience`, which means the rule accepts the cluster's default-audience tokens, and every pod already has those projected.